# How to trim the input of a Claude API request

Trimming means removing input that the task doesn't use. It is one of three ways to give Claude less to read; the others are deferring content until it is needed and returning only the needed data through more efficient access. The benefit shows up in time to first token (TTFT), the delay before the response begins.

1. **Cut unused prompt text.** Go through the prompt and remove the parts the task makes no use of.

2. **Audit material written for older models.** Review instructions, skills and tool descriptions that date from earlier Claude models. An audit does not always shrink the prompt: where a tool is under-described, the audit can make its description longer. Time the resulting diff as you would any latency change.

3. **Right-size images.** Send them at the resolution the task requires.

4. **Use context editing in long conversations.** This feature clears older content on the server. Every clear restarts the prompt cache at the point of the clear, so remove enough in one go to justify the restart. Then test recall on your eval (your set of test tasks), since the model may still need something that was cleared.

5. **Schedule edits between conversations.** Rewriting instructions or tool descriptions modifies the request's `system` or `tools` field. Changing these partway through a conversation can restart the prompt cache, so apply the new versions when a new conversation starts.

6. **Keep what the eval supports.** A trimming change can add a call or add tokens somewhere else, so retain it only after measuring.